To start up, a Zoom App has to initialize the SDK and declare the capabilities (SDK APIs) it wants, and the method for that in `@zoom/appssdk` is `config()`. When the app later needs the user's authorization without sending them to a browser, it triggers In-Client OAuth through `authorize()`. The zoom-apps-sdk skill of the partner-built Zoom plugin shows the authorization call taking a code challenge and state fetched from the app's backend:

```javascript
const { codeChallenge, state } = await fetch('/api/auth/challenge').then(r => r.json());
await zoomSdk.authorize({ codeChallenge, state });
```